The search skill of Anthropic's enterprise-search plugin gives Claude a template for searches that find nothing. Claude states the query and the list of sources searched, then offers three suggestions: broader terms, a different time range, or a check on whether the relevant source is connected.

```
I couldn't find anything matching "[query]" across [list of sources searched].

Try:
- Broader terms (e.g., "database" instead of "PostgreSQL migration")
- Different time range (currently searching [time range])
- Checking if the relevant source is connected (currently searching: [sources])
```